Reviewing settings the week before a rollout, an engineer at a music-lesson planning platform finds an organization-wide option that a colleague switched on earlier. The rollout adds studios that were never approved for extra safeguards, and he wonders whether the option affects them.

If the option is Access Transparency, it does. On Claude Platform, customers without Enterprise Frontier Safeguards (EFS) have an unmarked user profile, and their requests go through the workspace without EFS. When Access Transparency is on for that workspace, or for the platform's whole organization, Anthropic can refuse these requests, because the user profile isn't approved. Both levels count, so checking the workspace alone isn't enough.

Before sending any of the studios' requests, the engineer asks the platform's Anthropic account team how to serve these customers. Moving them to the workspace with EFS on is never allowed.